**Titan MCP is read-only, right? Claude just looks at my mail?**

No, it can also make changes. With Titan MCP, the integration in the Titan Email plugin from the Claude marketplace, Claude can send and reply to email, create calendar events with invites, create and complete tasks, create folders and labels, set up mail filter rules, and apply labels to messages. Two of these actions reach beyond your own account. The listing warns: "Sending email and creating events notify other people, so review these before approving them." Check an outgoing message or a meeting invite before you approve it.